A nightly job that processes queued documents with Claude can be declined by a safety classifier just as a user-facing call can. So can the code that resends a request after a failed attempt. Neither should be left out when you arrange for refused requests to go to a second model. Giving background workers and retry handlers their own fallback is part of the Claude Platform best practice of covering every request path.